The `settings` object in the example response of the Claude Tag Update Slack Workspace endpoint (Claude API, beta, `POST /v1/organizations/claude_tag/slack_workspaces/{id}`) contains six fields: `enabled`, `environment_id`, `guest_policy`, `instructions`, `model` and `reply_mode`. Two of them are objects with a `type` key, and the strings for `environment_id`, `instructions` and `model` are placeholders.

```json
"settings": {
  "enabled": true,
  "environment_id": "environment_id",
  "guest_policy": {"type": "allow"},
  "instructions": "instructions",
  "model": "model",
  "reply_mode": {"type": "automatic"}
}
```